**Replacing or expiring an instruction without breaking history**

Lost cache hits, invalidated thinking blocks on models with preserved thinking, and a possible 400 error are the costs of rewriting or deleting a system message already sent in a Claude API conversation. The damage covers everything after the altered message. Two append-only patterns avoid it. When an instruction needs revising, add another mid-conversation system message with the new wording. When guidance is known to apply to a single turn, mark it `clear_at: "next_user_message"` on first send, making it a turn-scoped system message (beta header `mid-conversation-system-clear-at-2026-08-21`), and never remove it.